**Post-incident review: two devices kept signing each other out**

**Summary.** During a pilot of a note-taking app, one tester had to sign in again nearly every time he switched between laptop and phone. The app uses Sign in with Claude, a Beta Service whose endpoints, parameters and behavior can change. It requests only sign-in scopes plus offline access, the approval that lets an app keep its access. Each device stores its own tokens.

**Sequence.**

1. The tester signed in on the phone with offline access. That sign-in ended the earlier tokens, including the set on the laptop.
2. The laptop tried a refresh with its refresh token, which had been replaced, and received `invalid_grant`.
3. The laptop client launched a new offline-access sign-in without asking him. Completing it ended the phone's tokens.
4. The phone failed its next refresh and repeated step 3 in the other direction.

**What worked.** Both clients read `invalid_grant` as meaning that the user is signed out. That error is the signal to rely on, since Anthropic sends an app no notification when a sign-in connection (the lasting link between the app and the user's Claude account) ends. Requesting offline access on the new sign-in was also right.

**What failed.** The clients began the sign-in themselves. A sign-in with offline access ends the user's tokens on other devices, so an app with per-device tokens should leave it to the user to start.

**Fix.** After `invalid_grant`, each client shows a signed-out screen with a sign-in button and waits. Pressing the button starts a sign-in with offline access. The other device still loses its tokens at that point, but only after the user has chosen to sign in.